**Legacy MCP client against a modern-only server over HTTP**

Legacy clients of the Model Context Protocol (MCP) use revision `2025-11-25` or earlier and begin with `initialize`. Over HTTP, a request from such a client to a modern-only server (revision `2026-07-28` or later, per-request metadata) is missing the required headers. Server validation rejects it with `400 Bad Request`. One case differs: a client on the deprecated HTTP+SSE transport fails at its opening `GET` instead.